How much more overhead does the higher setting bring? On the Claude API, the gap is 2 tokens on Claude Opus 4, 92 on Claude Haiku 4.5, 120 on Claude Opus 5 and 129 on Claude Opus 4.7. The gap is in the tool use system prompt, which the API includes automatically with `tools`, and it follows `tool_choice`: the lower count applies to `auto` or `none`, the higher to `any` or `tool`. That ordering holds for every model that has both counts listed.